**What permission do I need to edit the excluded roles?**

*And does the edit leave a record?*

Changing role exclusions in Inference hooks, the Claude Enterprise feature that sends prompts and tool calls to your AI security server for a verdict, requires identity management permission. Configuring Inference hooks in general needs `organization:manage`, held only by the **Owner** and **Primary owner** roles.

Each edit is recorded. Your organization's Activity Feed logs changes to the exclusion list as role permission changes, under two names:

- `rbac_role_permission_added`
- `rbac_role_permission_removed`

The feed covers the other scoping controls as well. Changes to the **Inspect** setting, and to the roles inspected under **Only selected roles**, are recorded there too.